**I heard Anthropic shut down the Usage and Cost API. Is my dashboard about to break?**

No, it was not shut down. On October 29, 2026, the Usage and Cost API became a legacy API, and it remains supported. The same status applies to four endpoints of the Claude Enterprise Analytics API: `usage_report`, `cost_report`, `user_usage_report`, and `user_cost_report`. All four are still supported too.

The newer option, launched that same day, is the Usage and Cost Analytics API, in beta with the `analytics-usage-cost-2026-08-24` header. When you decide to move the dashboard, pick the guide that matches your integration: "Migrate from the Usage and Cost API" or "Migrate from the Claude Enterprise usage and cost reports."